**Are higher rate limits and a higher spend cap two separate requests?** *Claude API. Writing our team runbook.*

One button covers both. Open the Rate limits page in the Claude Console (platform.claude.com/spending/rate-limits) and choose **Request tier increase** to ask for higher rate limits or a larger monthly spend cap. Anthropic support can raise limits too, so list support.claude.com as the contact for urgent needs.

Add a separate runbook entry if you use Claude Platform on AWS. There, the button on the Rate limits page is labeled **Request higher limits**, again for both rate limits and the spend cap. Whoever clicks it needs the Admin role in the Claude Console and two IAM actions: `ListAccountRateLimitIncreaseRequests` and `CreateAccountRateLimitIncreaseRequest`.